Speechwriters polish a toast line by line and often reply with "keep that, but swap the last two sentences." If a long session is condensed at that moment, the exact draft has to survive.

Threshold compaction, in beta on the Messages API with the `compact-2026-01-12` header, summarizes older context at a token trigger and supports a keep-recent-turns pattern for this case. Ask the API to pause after the summary (Python):

```python
context_management={
    "edits": [
        {
            "type": "compact_20260112",
            "trigger": {"type": "input_tokens", "value": 100000},
            "pause_after_compaction": True,
        }
    ]
}
```

When the returned `compaction` block contains a summary, put it in an assistant message, reinsert the recent turns after it and send another request. Old thinking blocks in those turns need removing on models with preserved thinking.

A product that can carry on from the summary alone skips this. It omits `pause_after_compaction`, appends `response.content` and never rebuilds the message list.